The grant-rfp-writer skill in Anthropic's small-business plugin sets out what Claude does before a proposal is submitted. Claude is told to state exactly what is going, to whom, by when, and what it commits the organization to, with the reporting burden that follows a win included. It then waits for a yes. Only after that does it submit, early enough that portal traffic on deadline day is not a risk.